**Q: What process does the claude-tag-data-viz graphing skill ask Claude to follow when someone requests a chart?**

The graphing skill in Anthropic's claude-tag-data-viz plugin sets out four steps. First, Claude is to look at the data and decide what chart it deserves. Second, it is to infer colors from context. Third, it is to write a short script in its scratchpad that imports chartkit (the skill's kit of chart primitives), builds the figure with plain matplotlib or, for interactive output, a Recharts component, calls `finish` to apply the title and caption frame, and saves. Fourth, it is to render the chart and look at the result, fixing and re-rendering until it is right.